**Q: Most of our Claude API traffic is internal evals that we pay for ourselves. If those calls go out without the Linked billing beta header, are we doing it wrong?**

That depends on one field. Linked billing is the beta Claude Platform OAuth feature that lets a customer's Claude organization pay for usage in your product, and `billing_policy` is its request field. A request needs the `user-profiles-billing-2026-10-01` beta header only when it includes `billing_policy`. Eval calls that leave the field out are fine without that header.

If your eval code does send `billing_policy`, for example with `bill_to` set to `self` to say that you pay, the field is present and the header is required. Keeping evals on your own bill is correct either way, because you may not bill customers for your own testing or evaluations.